After hunting for a way to reach Anthropic, a freelance developer who builds tools with Claude comes across an email address in the Claude Help Center, in the article "Point of Contact for Authorities and Regulators." It looks like a direct line, and she considers sending her question there. She should not. That address is Anthropic's designated contact for government authorities and regulators, reserved for those bodies when they seek a point of contact, make official requests for information or documentation, or submit governmental requests to remove content. She is neither a government authority nor a regulator, so her message falls among the other types of inquiries, which Anthropic directs to separate mechanisms. If her inquiry is a request to remove content, the route is Illegal Content Reporting.